**I'm closing out old books and need a Claude API receipt from a long way back. I've scrolled through Invoice history in the Console and it just isn't listed. What now?**

Contact Anthropic's Support team. They are the route for help accessing older Claude API receipts and invoices that aren't available in the Console. While you wait, it may be worth checking email too: Anthropic automatically sends the invoice to the registered billing email address after each charge, and searching that inbox for the subject line "Your receipt from Anthropic" can turn up a past one. If the document isn't in that mailbox or in the Console's Invoice history section, Support is the place to ask.